**Matching the browser use tool to what your automation supports**

Suppose your browser automation can read console logs but cannot press and hold the mouse button or hold down a key. Claude should then be offered `read_console` and not `left_mouse_down`, `left_mouse_up` or `hold_key`. Four overrides are enough, since unlisted members of the Claude API's browser use tool stay at their defaults. They go in the toolset entry's `configs` object:

```json
{"type": "browser_toolset_20260801", "configs": {"read_console": {"enabled": true}, "left_mouse_down": {"enabled": false}, "left_mouse_up": {"enabled": false}, "hold_key": {"enabled": false}}}
```